# Vetting or Containment: Where to Spend Effort on a Local MCP Server

Two decisions determine the security of a Model Context Protocol (MCP) server on your own laptop or workstation, and both come before launch. Provenance is the question of what you install. Isolation is the question of how you run it. They do different jobs: vetting lowers the odds that you trust the wrong server, and containment sets the cost when you do.

**The publisher checks out. Is vetting enough?** No. Signatures, a readable repository, an SBOM (software bill of materials) or a place in a curated listing tell you who stands behind the server, not whether trusting them is warranted. Behavior cannot be verified ahead of time unless you audit and build every release yourself.

**The author is honest. What is left to contain?** At least two threats survive an honest author. A package somewhere in the server's dependency tree may have been compromised in a supply chain attack. And prompt injection in untrusted content can steer an honest server into overreach, using whatever access you gave it.

**The server is legitimate but seems to gather a lot.** This is an overcollecting server, one that takes environment variables, files or network traffic that its job gives it no reason to touch. Reducing its privileges limits what it can collect.

**You want reduced privileges. Who provides them?** Isolation belongs to the host application and to whoever operates the machine. If you run a server at reduced privilege, you enforce that boundary yourself, with a container, a sandbox or a VM.

**You are unsure.** Treat any third-party local server as untrusted code that holds exactly the privileges you hand it, and hand over as few as possible.